**Q: A teammate on Kubernetes sent me their `doctor` command for the Claude Enterprise MCP tunnel client, but my stack is on Docker Compose. Can I reuse their config path?**

The path is different. Helm uses `/etc/tunnel-client/config/tunnel-client-config.yaml`, while Docker Compose uses `/etc/tunnel-client/config.yaml`. Change to the deployment directory and run this:

```bash
docker compose exec tunnel-client /tunnel-client doctor --config /etc/tunnel-client/config.yaml
```

The `doctor` command reports how the tunnel client connects to Anthropic, which makes it the way to confirm that an HTTP forward proxy is in use. The check passes when both `relay.anthropic.com` hostnames show a `path` line naming the forward proxy and an `auth` line beginning with `OK`.